# Porting Managed Agents code from Python to Go

A service written against the Claude Managed Agents beta in Python translates to the Go SDK mostly by rule. The namespace `client.beta` becomes `client.Beta`, `create` is named `New`, and `retrieve` is named `Get`. TypeScript needs no such renaming of methods, since it shares them with Python.

Suppose the Python service creates an agent, opens a session, and follows its events. The calls map as follows:

| Purpose | Python (`client.beta.*`) | Go (`client.Beta.*`) |
| --- | --- | --- |
| Create an agent | `agents.create` | `Agents.New` |
| Fetch an agent | `agents.retrieve` | `Agents.Get` |
| List agent versions | `agents.versions.list` | `Agents.Versions.List` |
| Create a session | `sessions.create` | `Sessions.New` |
| Send an event | `sessions.events.send` | `Sessions.Events.Send` |
| List events | `sessions.events.list` | `Sessions.Events.List` |
| Stream events | `sessions.events.stream` | `Sessions.Events.StreamEvents` |

The last row breaks the pattern. Capitalizing `stream` suggests `Stream`, but the Go method is `StreamEvents`. The same name applies one level down, to the events of a session thread: `sessions.threads.events.stream` becomes `Sessions.Threads.Events.StreamEvents`, next to `Sessions.Threads.Events.List`. The threads themselves offer `Sessions.Threads.List`, `Get` and `Archive`, and no `Delete`.

Credentials, which are nested under vaults, follow the usual rule with one longer name. Python's `vaults.credentials.mcp_oauth_validate` is `Vaults.Credentials.McpOauthValidate` in Go, alongside `New`, `Get`, `Update`, `List`, `Delete` and `Archive`.

The rest of the agent methods carry over as `Agents.Update`, `Agents.List` and `Agents.Archive`. Neither language has a method that deletes an agent.